# How to Learn the Model Context Protocol with Claude Academy

The Model Context Protocol, abbreviated MCP, is one of the three things named in the description of Claude Platform, next to the API and Claude Console. Claude Platform is Anthropic's offering for building Claude into your products and going from a first call to production. These steps lay out a route through the MCP courses at Claude Academy.

**Step 1: Learn the names of the primitives.** MCP has three core primitives: tools, resources, and prompts. They connect Claude to external services.

**Step 2: Take Introduction to Model Context Protocol.** This course covers those three primitives while you build MCP servers and MCP clients from scratch. The SDK it works with is the Python SDK. Plan for about 1 hour, which covers 10 lessons and 1 quiz.

**Step 3: Continue with the advanced course.** Beyond the introduction, Claude Academy offers "Model Context Protocol: Advanced topics", made up of 11 lessons and 1 quiz. Taking both MCP courses means 21 lessons and 2 quizzes in total.

**Step 4: Check your recall.** Try these questions without looking back:

- Which three primitives does MCP define as core? Tools, resources, and prompts.
- What do they connect Claude to? External services.
- Which SDK does the introductory course use? The Python SDK.
- Does the introductory course build only servers? No, it builds clients as well.